The back end of a game-dialogue generator already holds one token that checks whether studios are connected and bills their requests. To add a usage page, an engineer plans to reuse that token and widen its permissions if needed.

In Linked billing under Claude Platform OAuth (beta), that token belongs to the app's operator service account. It shouldn't be used for the Usage and Cost Analytics API, which reports usage per user profile and expects an Admin API credential. By default, the account's federation rule grants `workspace:developer`, not `org:admin`.

Adding `org:admin` to the account is the wrong fix, because the scope covers the whole Admin API and not only usage reporting. The engineer leaves the operator service account as it is. The usage page gets a separate Admin API credential, such as an Admin API key or an OAuth access token with `org:admin`.